Sorting a spreadsheet of services, an architect at a coffee-roasting chain marks where each Claude-calling program lives: tasting-note drafts on App Service, a wholesale email helper on Functions, a demand commentary job on Azure Kubernetes Service (AKS). She needs to know which sign-in method each row gets.

Workload Identity Federation, which swaps a Microsoft Entra ID token for an Anthropic access token, offers two routes on Azure. The first two rows take the managed identity route, which covers VMs, VM Scale Sets, App Service, Functions and Container Apps. There the program contacts the platform's local token endpoint, receives an Entra-issued JSON Web Token (JWT) for the managed identity assigned to it, and exchanges that JWT with Anthropic at `POST /v1/oauth/token`.

The AKS row is the exception. Workloads on AKS obtain their token through Entra Workload Identity instead.